Planning next year's roadmap for a birdwatching app, a developer has two questions about Claude Sonnet 5.6. How long can the team count on the model, and will it know about a species renamed in November 2026?

On lifespan: Claude Sonnet 5.6 was released on December 21, 2026, with the status Active (latest). Retirement will happen no sooner than December 21, 2027. That date is the earliest possible one, not a scheduled shutdown.

On knowledge: the release date is not the cutoff. The training data cutoff of Claude Sonnet 5.6 is October 2026, and so is its reliable knowledge cutoff, meaning the date through which its knowledge is most extensive and reliable. A November 2026 renaming falls after both, so the app should include such updates in the prompt instead of expecting the model to recall them.